Jackson Databind annotations from `com.fasterxml.jackson.annotation` shape the JSON schema that the Claude Java SDK derives from a class for structured outputs. Four of them have an effect:

- `@JsonClassDescription` attaches a description to a class.
- `@JsonPropertyDescription` attaches one to a field or getter method.
- `@JsonIgnore` drops a `public` field or getter from the schema.
- `@JsonProperty` brings in a non-`public` field or getter.

```java
@JsonClassDescription("The details of one published book")
static class Book {
    public String title;

    @JsonPropertyDescription("The year in which the book was first published.")
    public int publicationYear;

    @JsonIgnore
    public String genre;
}
```